One guest of a hotel concierge chatbot had a reply halted on Tuesday. Since then, even "What time is breakfast?" has been declined in that thread. The bot runs on `claude-opus-5-6` through the Messages API and resends the full saved history with every request.

The saved history is the cause. The earlier reply ended as a streaming refusal, meaning a safety classifier stopped it and the stream finished with `stop_reason` `"refusal"`. A declined turn affects the rest of the conversation: while it stays in the history, later requests to the same model keep getting refusals.

The fix has two steps, both taken when the stream ends with `"refusal"`. Replace the partial text in the chat window with a message, and remove the declined turn from the stored history. In Python, when the guest's message is the last item in the list, `messages.pop()` removes it.